Mid-conversation system messages, which are `role: "system"` entries placed inside `messages[]` in the Claude API, require no beta header. The supported models are Claude Opus 5, Claude Opus 5.6, Claude Opus 5.5, Claude Opus 4.8, Claude Fable 5, Claude Fable 5.1, Claude Fable 5.2, Claude Mythos 5, Claude Mythos 5.1, Claude Mythos 5.2, Claude Sonnet 5.6, Claude Sonnet 5.5 and Claude Haiku 5.5. The platform in use also matters when deciding whether to send one.